The MCP Events extension, as accepted in SEP-3415 (Final, created 2026-10-05), lets an MCP server POST signed events to a client's callback URL. It offers no mechanism for those webhook deliveries to pass bearer tokens through, to run an OAuth client-credentials grant, or to attach OIDC identity tokens on the tenant's behalf. The proposal leaves the three open only as possibilities: a future revision may consider them if deployment experience warrants it.